# A short history: from the Python Claude Code SDK to the Claude Agent SDK

Anthropic's Python library for agents began as the Claude Code SDK, and several of its features date from the 0.0.x releases under that name.

**0.0.13** changed a field name in API responses: `cost_usd` became `total_cost_usd`.

**0.0.16** brought in `ClaudeSDKClient`, a client for bidirectional streaming conversation.

**0.0.17** dropped the dependency on asyncio so that the SDK would be compatible with Trio.

**0.0.22** introduced two features and one restriction. Custom tools appeared, implemented as in-process MCP (Model Context Protocol) servers, and hooks appeared alongside them. The restriction concerned the client from 0.0.16: `ClaudeSDKClient` could no longer be run in different async contexts.

**0.1.0** gave the library its new name. The Claude Code SDK was renamed the Claude Agent SDK to better reflect that it builds AI agents across all domains, with coding being only one of them.

**0.1.4** extended the custom tool mechanism from 0.0.22, allowing tool calls on SDK MCP servers to return image content blocks.

The version numbers help in dating an old code sample. A snippet that reads `cost_usd` from a response was written for a release before 0.0.13, and one that shares a single `ClaudeSDKClient` across different async contexts assumes behavior that ended in 0.0.22. A custom tool that returns an image needs 0.1.4 or later.